A corporate development manager needs a profile of a venture-backed software firm that is not listed on any exchange. He usually begins with annual reports and proxy statements, and he is unsure where to look this time.

Anthropic's initiating-coverage skill, in the anthropics/financial-services repository on GitHub, addresses this case in Task 1 (Company Research). Its list of SEC filings applies to public companies, and it gives a separate set of primary sources for private ones. These are the company's website and blog, press releases and media coverage, LinkedIn for management bios, and Crunchbase or PitchBook for funding history.

In practice he reads the firm's own site and blog, collects announcements and press coverage, builds executive backgrounds from LinkedIn, and reconstructs the fundraising record from either Crunchbase or PitchBook.